An export request to the Canva Connect API names its design by ID, as in this call from the canva-creator skill of Anthropic's small-business plugin:

```
POST /exports
{
  "design_id": "<design_id>",
  "format": {
    "type": "png",
    "export_quality": "regular",
    "pages": [1]
  }
}
```

For a design ID that is wrong, the skill's API reference has Claude list the designs again and confirm which ID is correct. The error code that the reference associates with a wrong design ID is `DESIGN_NOT_FOUND`.